**Q: Essential vs. nonessential telemetry blocking: what's the difference for Claude Code?**

Both settings are on the **Telemetry & updates** page of the Enterprise Admin Console, under **Organization settings > Desktop 3P**, and they have different effects on Claude Code in the terminal.

**Block essential telemetry** makes Claude Code send no error reports.

**Block nonessential telemetry** turns off automatic updates and the `/feedback` command. Keep the loss of automatic updates in mind, because some console settings need a minimum version. **Enable tool search**, for example, requires Claude Code 2.1.359 or later.